**Q: Long-time Java dev, first time with Claude tools. Can an ordinary class serve as the tool definition, and is there a catch in how I declare it?**

The Anthropic Java SDK can derive a tool from an arbitrary Java class. The class name, converted to snake case, becomes the tool name, and the fields become the tool's parameters.

```java
@JsonClassDescription("Get the weather in a given location")
static class GetWeather {

    @JsonPropertyDescription("The city and state, e.g. San Francisco, CA")
    public String location;
}
```

This class yields a tool named `get_weather` with a `location` parameter. The annotations come from `com.fasterxml.jackson.annotation`.

The catch is the declaration: the class must be top-level or a `static` nested class. The SDK uses Jackson Databind (`com.fasterxml.jackson.databind`) to deserialize tool inputs into instances of your class, and that library cannot instantiate non-static inner classes.